**Q: Am I right that the code on my Cardputer-Adv comes from the `buddy/` folder in the build-with-claude repo I cloned, so that's where edits belong?**

Yes. In the local `build-with-claude` clone, the `buddy/` directory is the MicroPython payload, and the m5-onboard skill installs it onto the Cardputer-Adv's `/flash/`. Both m5-onboard, which provisions the device, and cardputer-buddy, which iterates on apps afterward, belong to the cwc-makers plugin in Anthropic's claude-plugins-official repository.

The cardputer-buddy skill is explicit about the working location. It tells Claude: "Work inside that clone." The clone is of `moremas/build-with-claude`, which the plugin's `/maker-setup` command fetches as its first step before detecting the device, flashing UIFlow 2.0 firmware and installing the app bundle.